Emeka maintains internal scripts for a furniture warehouse and has a dozen functions that Claude on Amazon Bedrock should be able to call. He already has example inputs for each one in JSON, and he does not want to type out the structure of every argument by hand.

Each tool needs a JSON schema, which tells Claude what arguments the function expects, and that schema can be generated automatically. Emeka searches for "JSON to JSON Schema converter" and picks one of the many free online tools. He pastes in his sample JSON, and the converter analyzes the data and creates a proper schema structure. He then removes any `$schema` declarations from the output, because they are not needed. One step remains after that: adding a detailed description to each property so that Claude understands what every argument does.